**My understanding is that Rubrik Code Guardian analyzes a copy of our repos, and that it handles Azure DevOps as well as GitHub. Have I got that right?**

Both points are right. Anthropic says that Rubrik Code Guardian uses frontier AI models from Anthropic to review a secure copy of GitHub or Azure DevOps repositories, looking for multi-step attack paths. It helps security and engineering teams rank issues by severity and turn confirmed critical ones into tracked tickets. The product is listed on Claude Marketplace, Anthropic's catalog of partner tools and services, and was one of the additions for securing code and systems announced on November 4, 2026.